A warehouse inventory system written in Ruby talks to the Claude API through its own small HTTP wrapper and doesn't use the Anthropic SDK. The developers trace the system with OpenTelemetry, and they want Claude API spans, the trace records of API work, tied to the restocking job that triggered them.

Code that uses raw HTTP or another client makes this link by injecting the active span's trace context into the request headers. Trace context is the information that identifies the current trace and span. In Ruby, one line writes it into the headers:

```ruby
OpenTelemetry::Trace::Propagation::TraceContext.text_map_propagator.inject(headers)
```

Here `headers` holds the headers for the outgoing Claude API request. The wrapper runs this line while the restocking span is active, and then sends the request with those headers. Applications that use the Anthropic Ruby SDK connect the spans by calling the SDK inside their own span.